**When delegation keeps failing in a narrowed-down session**

Wei configured his main Claude Code agent so it can call on only a few specialist helpers. Now and then a handoff fails with `subagent_type is required: the general-purpose agent is not available in this session`, and he is unsure whether his setup is broken.

The error means Claude called the Agent tool without a `subagent_type` in a session that has no general-purpose subagent as a fallback. Usually it needs no action, because the message lists the subagents the session does have and Claude can retry with one of them.

If Claude keeps failing, Wei adds `general-purpose` to his `tools: Agent(...)` allowlist. When the cause is instead `CLAUDE_AGENT_SDK_DISABLE_BUILTIN_AGENTS=1` in non-interactive mode, which removes every built-in subagent, the fix is to unset that variable.

Older logs read differently. Before Claude Code v2.1.235, the same call failed with `Agent type 'general-purpose' not found`.